The sales knowledge base of Anthropic's business development team is a document collecting the questions most commonly received in the sales inbox, together with the team's best answers. John Albert, who calls it a foundational piece of the inbound setup in his August 7, 2026 article, had Claude help create it by pointing Claude to the relevant sources of information. In the team's setup Claude reads it before drafting replies, and continuously checks it, flagging potentially stale information that users can validate.